**Q: A colleague told me the phrase "agentic thinking divide" shows up in an Anthropic guide for enterprises. Is she remembering that correctly?**

She is. Anthropic uses the phrase for one of the topics in its guide "Building AI agents for the enterprise," which it introduced in an article dated April 30, 2026. The guide explains how to overcome the "agentic thinking divide," and alongside that it addresses why some AI deployments compound while others stall. The same guide covers three pillars of enterprise AI transformation and a six-month framework for rolling out Claude Cowork.